**Every deploy of our Claude agents shows up twice in the Actions tab: once for my merge, once for the bot's lockfile commit. How do I stop the second one?**

Exclude the lockfile from the push trigger. Your workflow runs `ant apply` when something is pushed to `main`, and its last step pushes an updated `claude-lock.json`, the file that records which resource each of your files created. A path filter keeps that commit from starting the workflow again:

```yaml
on:
  push:
    branches: [main]
    paths-ignore: [claude-lock.json]
```

Merges that change agent, environment, skill or other resource files still trigger an apply. Don't solve the problem by dropping the lockfile commit, since the next run needs that file to update existing resources instead of creating them again.